Healthy container logs are not where the MCP tunnels quickstart (Claude Platform, research preview) stops. The finish line is in the Claude Console: a session in which a tool gets called through the tunnel and the result comes back and is shown. That sequence, call first and result second, confirms the full path from Claude to the private sample MCP server. The message used to trigger it names the sample server's `hello` tool and reads "Use the hello tool to greet tunnel."